An installation artist is building a scrolling sign that shows Claude's replies, and she notices that the longest replies never reach it. The Hardware Buddy BLE Protocol, which the Claude desktop apps speak over Bluetooth LE, fires a one-shot event for each completed turn:

```json
{
  "evt": "turn",
  "role": "assistant",
  "content": [{ "type": "text", "text": "..." }]
}
```

`content` is the raw SDK content array, which holds text blocks, tool calls and any other content from the message, so her sign should not assume that every item is text. The missing replies come from a size limit: events that serialize larger than 4KB are dropped. The limit is measured in UTF-8 bytes and not in character count, which matters for characters that take more than one byte.